Suppose an agent starts a slow build through an async tool, and the application replies to the call with `status: "running"`. The build later finishes and many turns pass. Even so, tool result clearing on the Claude API leaves that call and all its results alone, and their tokens continue to occupy the prompt. This is by design in `clear_tool_uses_20250919`, the context editing strategy (beta), which never clears calls answered as running, whether or not they have since ended.